After triple-checking the spelling of `/v1/organizations/webhooks`, a backend developer at a furniture assembly help app still gets a `404` when registering a notification URL. The path is correct and the Admin API key is valid.

A `404` is what requests return when organization webhooks, a beta feature of the Claude API (header `webhooks-2026-10-07`), aren't turned on for the organization. Access follows three cases, and the first one that fits applies:

1. With HIPAA readiness enabled, the organization can't use organization webhooks, whatever else is true of it.
2. If it can use customer-managed encryption keys, it has organization webhooks.
3. Any other organization has to request access from its Anthropic account team. This includes one that has only customer-owned storage.

The furniture app fits neither of the first two cases, so the developer's next step is to contact the account team.